Task budgets, Managed Agents session budgets and workspace spend limits are three Claude Platform controls that sound alike, and only the first reduces cost per task. A task budget (beta on the Claude API, streaming required, not available on every current model) is visible to the model, which paces its own token use accordingly. The other two save no money on an individual task. A session budget is a hard dollar stop on a Managed Agents session, and a workspace spend limit is the final backstop on a whole workspace, so their role is to cap the damage.